A project that uses Bedrock through the `anthropic` Python SDK 0.x may depend on the SDK's old region fallback. The move to 1.x is the point to review that dependence, one client construction at a time, in application code, tests and notebooks within the upgrade's scope. Installed packages and vendored third-party code are never edited. The constructor calls that belong on the review list begin like this, for the two Bedrock client classes:

```
AsyncAnthropicBedrock(
AnthropicBedrock(
```